**Q: How does Anthropic frame what agentic coding changes about building software? I'd like its actual wording for a talk I'm giving.**

Two phrases from Anthropic's guide "Scaling agentic coding across your organization" should serve you. The guide argues that agentic coding represents a fundamental shift in how software is built, "from human-written to human-guided development." It also says, "Agentic coding is your team's cognitive multiplier."

Both lines come from the "Looking forward" part of chapter 7. They are Anthropic's own argument, so attribute them that way, and note the date: the guide reflects insights as of August 2025 and says that best practices continue to emerge as agentic coding evolves rapidly.